**A 24-hour gap between flight and hotel**

Travellers who want both a plane ticket and a room from the same Claude plugin need to allow 24 hours between the two purchases if that plugin is LetsFG. The LetsFG listing in the Claude marketplace explains that it does not sell the two as a package; each is its own booking, and the second becomes possible 24 hours after the first is booked.